**`"resources": "dynamic"` in a skill entry**

`"dynamic"` is the string that a `skills/list` entry carries in its `resources` field when the skill's content is generated dynamically. It replaces the array that would otherwise enumerate the skill's files with digests and sizes:

```json
"resources": "dynamic"
```

The rule belongs to SEP-2640, the Model Context Protocol (MCP) Skills Extension proposal created on 2026-04-23 and preserved as a Final historical record, in which a skill is a directory of agent instructions with a `SKILL.md`. Dropping the field is not an alternative, because an entry with no `resources` at all is invalid.